**Checklist: a reusable constructor for Claude API search results in Go**

An application that wants Claude to cite retrieved passages sends them as `search_result` blocks. Wrapping the struct literal in a small function keeps the details of the Anthropic Go SDK in one spot. This version serves a recipe app:

```go
func recipeResult(source, title, passage string) anthropic.ContentBlockParamUnion {
    return anthropic.ContentBlockParamUnion{OfSearchResult: &anthropic.SearchResultBlockParam{
        Source:    source,
        Title:     title,
        Content:   []anthropic.TextBlockParam{{Text: passage}},
        Citations: anthropic.CitationsConfigParam{Enabled: anthropic.Bool(true)},
    }}
}

msg := anthropic.NewUserMessage(
    recipeResult("https://recipes.example.com/risotto", "Risotto", "Add the stock one ladle at a time."),
    anthropic.NewTextBlock("How should I add the stock?"),
)
```

Check these points before merging such a function.

1. **The return type is the union.** The function returns `anthropic.ContentBlockParamUnion`, because that value is what goes to `anthropic.NewUserMessage` as a content block.
2. **The struct is addressed.** `OfSearchResult` holds a pointer, so the literal starts with `&anthropic.SearchResultBlockParam`.
3. **The passage is wrapped.** `Content` is typed `[]anthropic.TextBlockParam`, so the `passage` string becomes the `Text` of a slice element.
4. **The flag uses the helper.** `Enabled` on `anthropic.CitationsConfigParam` is written as `anthropic.Bool(true)`.
5. **The flag lives in the block.** The citations config belongs to the individual search result. Because the function sets it, every block that the function builds has citations enabled.
6. **Tool-driven retrieval is planned for.** If the app later gives Claude a recipe search tool, the retrieved text can travel as `search_result` blocks inside the tool result. The cited text then returns in the citations of the response's text blocks, which Go code reads from each `TextBlock`'s `Citations`.